**The `anthropic-beta: ce-plugins-2026-09-01` header on List Plugin Marketplaces**

`anthropic-beta: ce-plugins-2026-09-01` is the beta header for the Plugins API, which only Claude Enterprise organizations can use. List Plugin Marketplaces accepts the header but does not require it. Leaving it out has one condition: the request must then send `anthropic-version`. The following call omits the beta header and supplies version `2026-10-21`:

```bash
curl https://api.anthropic.com/v1/organizations/plugin_marketplaces \
    -H 'anthropic-version: 2026-10-21' \
    -H "Authorization: Bearer $ANTHROPIC_API_KEY"
```